**Q: The Connect storage dialog has no "exclusively for one of your customers" checkbox for me. Just continue without it?**

Cancel the dialog. When **Use this storage destination exclusively for one of your customers** doesn't show up in the Claude Console, register the customer's bucket with the Admin API instead. Call `POST /v1/organizations/external_storage` and set `user_profile_id` to the customer's user profile ID.

Continuing is risky because Enterprise Frontier Safeguards (EFS, in beta on Claude Platform) needs the user profile set when the bucket is connected. You can't add it afterward, and a bucket without it can receive other customers' data.